The TRES Finance tres-asc845-swap-reprice-skill, which reprices swap inflows under ASC 845 to bring a clearing account to zero, does not exclude subtransactions that already have a manual fiat value. These are the ones where `isManualFiatValue` is true because they were manually repriced earlier. The skill tells Claude to flag them but still overwrite them, and the overwrite happens only after the user has confirmed the batch.